**Our team shares a Claude project, and the Drive option is disabled when I try to add files. What am I doing wrong?**

Nothing. Adding Google Drive files to a project's Files works only in private projects, and the option is disabled for shared projects.

In a private Claude project, open the project and find the Files section, click the "+" button, and select "Drive." Then search your recently accessed documents or paste the document's URL. The document joins the project knowledge, meaning the material Claude can access when you chat in that project.